"How did this customer's plan get to its current state?" An account manager at a Zoom partner is preparing for a renewal call and wants the history of changes to one customer's plan, which the current details alone may not explain.

The Zoom Commerce API provides `getSubscriptionVersions` for that question. It gets the subscription changes/versions for a given subscription number. The path is the single-subscription path with `/versions` added at the end:

```
GET https://api.zoom.us/v2/commerce/subscriptions/{subscriptionNumber}/versions
```

The developer supporting the account manager replaces `{subscriptionNumber}` with the customer's subscription number. Leaving off `/versions` reaches a different operation, `getSubscriptionDetails`, which gets the subscription's details. Both appear under the Subscription tag of `commerce.md`, the Zoom plugin's Commerce endpoint inventory in anthropics/knowledge-work-plugins. The exact scope for each should be checked on its Zoom API Hub operation page.